**Briefing: the Origin plugin for Claude**

Origin is a plugin listed in the Claude marketplace on claude.com. Its tagline reads "See what AI agents are doing across your endpoint fleet," and the listing says that users can see this activity without leaving Claude. An endpoint fleet here means the set of endpoints, or devices, that an organization runs.

*How it connects.* According to the listing, Origin Analytics links Claude to the organization's live endpoint telemetry, the data that those endpoints report. The link runs through a typed analytics graph, which the listing describes as spanning five kinds of thing: endpoints, identities, sessions, prompts, and files.

*What it adds to Claude.* The plugin provides two tools. One is named `analytics_describe_schema` and the other is named `analytics_query`.

*What the listing promises about answers.* Origin's listing claims that every answer comes from the user's real data, and it puts the claim in four words: "never inferred, never stale." This is the listing's own statement about the product. It sits alongside the description of the telemetry as live, and both describe answers drawn from current data about the organization's own fleet.